An energy-audit agent on Claude Opus 5.5 reviews building after building in a single session, gathering meter readings through tools. Its developer needs the history to stop growing and is about to write code that trims old readings in place.

Claude Opus 5.5 is a model with preserved thinking. On such models, editing an earlier tool result invalidates the thinking blocks after it, and the request can get a 400 error. Server-side compaction on the Claude API is the replacement for pruning in application code. Like server-side context editing, which clears stale tool results, it doesn't count as rewriting a tool result.

One caution remains. Turns kept after a compaction's summary follow their own rules about when to send their thinking back and when to remove it, and the request can still fail. The developer should check those rules for any turns retained.